**Where to find Zoom REST API design patterns for Claude**

A developer who needs to know which base URL a Zoom REST API call goes to, how regional routing works, which identifier to pass, how times are formatted or which request conventions apply can find these topics in one document. It is called API Architecture and belongs to the rest-api skill of the Zoom Plugin. Anthropic's knowledge-work-plugins repository on GitHub hosts this partner-built plugin, which helps Claude plan, build and debug integrations with Zoom.